**We hardened our Managed Agents setup on the Claude API. Can I assume the same checklist carries over to Bedrock and Google Cloud unchanged?**

Don't assume it. Claude Managed Agents is in beta on both, and each has a caveat.

On Amazon Bedrock, some of the security settings are not available and some have other defaults, so check what differs before applying your checklist. AWS describes what you secure there in [Security and IAM roles for Claude Managed Agents](https://docs.aws.amazon.com/bedrock/latest/userguide/claude-managed-agents-bedrock-security.html).

With Claude Models on Google Cloud (Anthropic managed), the item to re-examine is workspaces. If your plan limits access by workspace, learn how access through Google Cloud IAM works before relying on that boundary.